Who controls the key when Anthropic encrypts an organization's Claude data with a key from that organization? The organization does, and it retains full control even while Anthropic is using the key for encryption. That is how a customer-managed encryption key, abbreviated CMEK, works. Eligible organizations on an Enterprise plan or the Claude Platform may enable it in place of the encryption Anthropic provides by default.